**Q: Three activity types sent, one rejected. Which?**

My request to the Claude Compliance API repeats `activity_types[]` three times and fails validation. The error doesn't print the bad value, so do I have to bisect?

**A:** There's no need. For an array parameter, the message puts the element's position right after the parameter name, then states the failed constraint:

```text
activity_types[].0: Input is not one of the permitted values.
```

Here the `0` identifies the element at position 0 of `activity_types[]`, and the text says that it isn't a supported activity type. This is a 400 `invalid_request_error`, so retrying unchanged won't help. Compare that element with the supported values in the Query compliance activities reference, correct it, and resend.